Copying a working Python call into a terminal, a developer of a vinyl-record grading app can't find where to put the location setting. In Python it was one argument. The cURL command has no such argument.

Claude Models on Google Cloud (Google managed) offers global, multi-region and regional endpoints, and the way to pick one depends on the caller. An SDK takes a region value when the client is created. This Python client uses the US multi-region endpoint:

```python
from anthropic import AnthropicVertex

project_id = "MY_PROJECT_ID"
client = AnthropicVertex(project_id=project_id, region="us")
```

A cURL request has no client, so the endpoint type appears in the URL in two places: the host and the `locations` segment. For the US multi-region endpoint, the host is `aiplatform.us.rep.googleapis.com`. Switching endpoint types in cURL means editing both parts of the URL, while in Python only the `region` value changes.